An online grocery service tags thousands of product listings with the Claude API. Its engineer throttles the job by counting calls only, then adds a second job that rewrites long supplier catalogs. He asks whether counting calls still covers him.

It covers only half the picture. Every Claude API usage tier (the level of limits an organization is assigned automatically) has rate limits expressed in two units. RPM is the maximum number of requests per minute. TPM is the maximum number of tokens per minute.

The tagging job sends many tiny requests, so RPM is the number it presses against. The catalog job sends few requests with a lot of text, so TPM matters more there. His throttle should track both. The Token Counting API (`POST /v1/messages/count_tokens`) counts a message's tokens before sending, which helps him manage rate limits.